**`~Class()`, `!Class()`, `pin_ptr` and `Marshal::Copy`**

These four names appear among the C++/CLI wrapper patterns in the Zoom plugin's `video-sdk/windows` skill, which it offers for exposing any native library to .NET. The destructor and the finalizer are used together to provide IDisposable cleanup:

```cpp
~Class()   // destructor
!Class()   // finalizer
```

`pin_ptr` combined with `Marshal::Copy` handles a different job, the conversion of arrays and buffers.